**Q: On the office network, Claude Code fails instantly with a certificate error. No countdown, no retries. Shouldn't it try again?**

Not for this kind of failure. Claude Code doesn't retry most TLS certificate validation failures. It reports them on the first attempt so you can fix the certificate setup right away. Typical causes are a TLS-inspecting proxy, a missing `NODE_EXTRA_CA_CERTS` bundle, or an expired certificate, so check those first.

Transient TLS conditions are different: Claude Code still retries something like a handshake timeout. If you recall watching certificate errors go through a long series of attempts, that was before v2.1.199, when Claude Code retried certificate failures through the full retry budget before showing the error.